# Timeline: A Tracked Zoom Meeting, from Setup to Logs

This timeline arranges guidance from the webhooks subscriptions reference of the Zoom plugin (`partner-built/zoom-plugin` in Anthropic's `knowledge-work-plugins` repository) in the order an integration meets it. Webhooks are real-time notifications that Zoom sends to an application's endpoint.

**Before going live.** The reference advises testing the endpoint to validate its signature handling. In its sample handler, that means comparing a computed HMAC SHA-256 signature with the request's `x-zm-signature` header.

**Once, at setup.** The app subscribes to the two meeting events it needs. In the plugin's example, `updateWebhookSubscription` is a helper that sends a PATCH request to `https://api.zoom.us/v2/webhooks/options`, and this call is a one-time step:

```javascript
await updateWebhookSubscription(token, ['meeting.started', 'meeting.ended']);
```

**When the meeting is created.** A `createMeeting` call creates it through the Zoom REST API:

```javascript
const meeting = await createMeeting(token, { topic: 'Team Standup', type: 2 });
```

**When the meeting begins.** The `meeting.started` webhook arrives, and the app starts tracking the meeting.

**When the meeting ends.** The `meeting.ended` webhook arrives, and the app processes attendance. This is the last of the example's four steps.

**If a delivery fails.** Should the endpoint answer with a 5xx response, Zoom retries the webhook, according to the reference, up to 3 times.

**When checking deliveries.** Webhook logs can be viewed in the Zoom Marketplace portal by following App → Webhooks → Logs.